**What are the usual mistakes when writing a skill for a Claude Code plugin?**

Anthropic's plugin-dev toolkit names four of them in its skill-development skill:

1. **A weak trigger description.** The frontmatter description is vague, lacks specific trigger phrases and is not in third person.
2. **Too much in SKILL.md.** Everything sits in one file, which bloats context when the skill loads.
3. **Second-person writing.** Instructions read "You should..." when they should use imperative form.
4. **Missing resource references.** SKILL.md never mentions references/ or examples/, the bundled resource folders, so Claude doesn't know those files exist.

For each one, the skill shows a bad example beside a corrected version.